Summarization, topic classification, to-do list generation, and sentiment analysis are routine tasks that follow a customer service call. At SK Telecom they are automated with Claude, while humans keep oversight of the results. The company's solution for this work is named Post-Call Processing, and Anthropic's case study describes it alongside In-Call Assist as one of SK Telecom's two key solutions.